The computer use tool, the browser use tool and a browser automation MCP server are all helpful ways to let Claude verify UI work. They serve as verification tools in long agent tasks: as an autonomous task grows in length, Claude needs to confirm that its output is correct without continuous human feedback. Anthropic lists providing such tools among its practices for workflows across multiple context windows with current Claude models, including Claude 4.6 and later models and Claude Haiku 4.5.